**Q: I already know Claude Sonnet 5.5 rejects `thinking: {type: "disabled"}`. What else will break when I move my agent over from Claude Sonnet 5?**

Four more breaking changes come with Claude Sonnet 5.5. A forced `tool_choice`, which requires the model to call a tool, now returns a 400. Thinking blocks are tied to the model and the conversation that produced them. Computer use on the Claude API and Google Cloud needs the `computer_toolset_20260801` toolset. Finally, the advisor tool rejects three models as advisors: Claude Opus 4.8, Claude Opus 4.7 and Claude Sonnet 5. If your agent names one of those as its advisor, choose a different one before switching.